# Handover memo: December 2026 changes for a Claude for Government tenant administrator

To the colleague taking over the tenant portal and the Admin Console, in release order:

**2026.12.07.1, plugins.** The **Plugins** card started indicating when an organization keeps its own copy of one of the tenant's plugins, or its own settings for it. The **Add plugins** dialog started asking for confirmation before an upload removes plugins. When it can't upload a dropped folder, or a file that changed after being chosen, it gives the reason.

**2026.12.09.1, app inventory.** The service began recording three things for each member: Claude Desktop version, operating system, and installer type. It counts them by organization. For device settings that the app reports, it counts names only and not values.

**2026.12.11.1, previews and tables.** Edits to **Organization instructions** on the **Config** page gained a view of the changed lines and words, visible during editing and in **Preview impact**. On the tenant portal's **Identity and access** page, **Preview routing** gained a warning for an address that has no active synced user for provisioning rules to match. The tables on the tenant portal's **Analytics** page received **Input tokens** and **Output tokens** columns.

**2026.12.16.1, keys.** If you can't find **Compliance API keys** in the tenant portal, look for **Admin API keys**. The page took that name where tenant usage keys, the beta keys for reading usage and estimated cost through the Analytics API, are available. Creating a key there now includes choosing what it can read.